**Linked billing puts support on the app operator**

Offering Linked billing, the Claude Platform OAuth beta feature that charges your product's Claude usage to a customer's own Claude organization, makes you the support contact. You handle everything about your app, and that covers the Claude usage you bill. Anthropic's part is limited to two pages in the customer's Claude Console: the approval page and the Linked platforms page. Every other question about the app reaches you, so give customers a way to contact you.